**I assume Canto put a technology executive in charge of its move to agents. Correct?**

That assumption is mistaken: Canto gave the job to its Chief People Officer. CEO Wain Kellum said in Anthropic's customer story on Canto's use of Claude that the shift is "primarily a people transformation," so the company tasked the Chief People Officer with the role of Chief Transformation Officer. She is accountable for working with Canto's functional leaders to move to an agentic operating model, in which AI agents take on part of the work, by aligning people, process and technology.